**The `@modelcontextprotocol/ext-apps` package**

`@modelcontextprotocol/ext-apps` is the package that MCP app widgets use to talk to the host and the server. A widget is an interactive UI, such as a form or picker, rendered inline in chat. On the browser side the package provides the `App` class, and on the server side it provides the `registerAppTool` and `registerAppResource` helpers. Messaging among widget, host and server is bidirectional and persistent. Anthropic documents this in `apps-sdk-messages.md`, a reference file of the `build-mcp-app` skill in the `mcp-server-dev` plugin, found in the GitHub repository anthropics/claude-plugins-official.